**Questions and Answers: Keeping Up With Community Skills in Legal Builder Hub**

*What is Legal Builder Hub?*
It is a plugin in Anthropic's claude-for-legal repository for discovering and installing community legal skills from GitHub registries.

*Does a user have to check the registries by hand?*
Not entirely. The plugin has interactive commands, which act only when invoked and suit the moments when a user is working a matter. It also has an agent that runs on a schedule, covering whatever changes while the user's attention is elsewhere.

*Which agent is that, and how often does it run?*
Its name is registry-sync, and its default cadence is weekly. It looks across the watched registries for new skills and updated skills. The notifications it posts follow the user's update preferences. Slack notifications require a configured Slack MCP server; without one, the agent writes its digest to a file.

*What does Lawvable contribute?*
Lawvable is behind two of the default watched registries. At `github.com/lawvable/awesome-legal-skills` is awesome-legal-skills, a curated list of AI agent skills for legal work. At `github.com/lawvable/agent-skills` is agent-skills, a curated collection of agent skills for legal work.

*If a new skill looks useful, what does the user see before installing it?*
The user sees the skill's SKILL.md file in raw form. Community skills are read before install, and the hub presents the actual text rather than a summary before the user accepts. The command for installing one is `/legal-builder-hub:skill-installer [skill]`.